Trouble on GitHub's side affects a Claude Tag Bundle's repositories: GitHub can fail or refuse Claude's requests, and a GitHub organization in the Bundle can block Claude's GitHub App with something like an IP allowlist, which is worth checking when the failure persists. An Anthropic check that can't be completed affects repositories and plugins alike, and plugins also fail when Anthropic can't read the list. The Claude Tag API, a beta for Claude Enterprise organizations only, reports all of these as status `503`.